# Rename, tag or fork? Choosing a session function in the TypeScript Agent SDK

Three functions in `@anthropic-ai/claude-agent-sdk` take the UUID of an existing session and either relabel it or copy it. Which one fits depends on whether you want to mark the conversation you have or start a second one from it.

| You want to | Call | Resolves to |
| :- | :- | :- |
| Give the session a name of your choosing | `renameSession(sessionId, title, options?)` | `void` |
| Attach or remove a label | `tagSession(sessionId, tag, options?)` | `void` |
| Take the conversation in another direction | `forkSession(sessionId, options?)` | `ForkSessionResult` |

**Pick `renameSession()` when the title is the problem.** It appends a custom-title entry to the session. The `title` string must still have content after whitespace is trimmed.

**Pick `tagSession()` for a label that may come and go.** Its `tag` parameter is typed `string | null`. A string sets the tag and `null` clears it.

**Pick `forkSession()` when the original has to stay as it is.** The transcript is copied into a new session, and the session you forked from is unchanged. A fork doesn't need a separate rename, because `options.title` names it at creation. When no title is supplied, the SDK builds one from the original session and follows it with `(fork)`.

If you expect to change your mind about a label, the first two functions allow it. Repeating `renameSession()` or `tagSession()` on a session is safe, and the latest title or the latest tag is the one that takes effect.

```typescript
await renameSession(id, "Billing migration");
await tagSession(id, "blocked");
const fork = await forkSession(id, { title: "Billing migration, plan B" });
```